**Auto mode after the built-in safety check ends**

Auto mode in Claude Desktop depends on the model provider's review once Claude Code's built-in safety check ends on February 16, 2027, at 10 AM Pacific Time (18:00 UTC). Sessions that get the provider's review work as before. An action that needs a review and doesn't get one waits for a user's approval or doesn't run. This holds for Claude Desktop on 3P with Amazon Bedrock Mantle.